Preserved thinking is stable on Amazon Bedrock, Claude Platform on AWS, Claude Models on Google Cloud and Microsoft Foundry, so a team might ask where the token counting rules for mismatched thinking blocks are stated to hold. Those rules say that a count can fail with the "bound to a different conversation" 400 when content before a thinking block changed, that `prefix_mismatch_behavior` is accepted with the `thinking-binding-controls-2026-08-01` beta header, that dropped blocks aren't counted, and that no `input_transformations` list comes back. Anthropic describes them for one platform: the Claude API.